**Q: My code treats `spend_summary.amount` as a number and fails on the Claude API's spend limit increase list. What is actually in that object?**

The value is a string. In the example response of the beta endpoint `GET /v1/organizations/spend_limit_increase_requests`, both `amount` and `period_to_date_spend` inside `spend_summary` are strings, so convert them before doing arithmetic:

```json
{
  "amount": "50000",
  "currency": "USD",
  "period": "daily",
  "period_to_date_spend": "12050.5"
}
```

The `"12050.5"` value shows that `period_to_date_spend` can contain a decimal part. The full `spend_summary` object in the example contains nine fields: `actor`, `amount`, `auto_raise`, `currency`, `period`, `period_to_date_spend`, `scope`, `source` and `spend_limit_id`.